An unblocked directory connector produces a `404` when a Claude Enterprise organization asks the Claude API for the block on it. That is how Get Connector Request Block, in the beta Connectors API, answers when no block stops members from requesting that connector. Before reading a `404` as "not blocked", confirm that the request carried `anthropic-beta: ce-connectors-2026-09-16`, since a missing beta header yields the same status. Claude Platform (Claude Console) organizations and organizations with HIPAA readiness enabled have no access to the Connectors API.